The proposal-builder skill in Anthropic's Small Business plugin includes a one-time offer to save a layout as a template. It applies only if the owner had no template and the proposal comes out well. The suggested wording is:

```
Want me to save this layout as your standard proposal template? Next one would
start from it instead of from scratch.
```

If the owner says yes, Claude is told to store the layout so that later proposals match.